Lena, a platform administrator, wants Claude to stop contacting a former supplier from Slack. The supplier uses many subdomains and several ports, and she has begun listing port numbers so that none slips through.

The list is unnecessary. When she blocks a domain in Claude Tag (Claude in Slack), leaving **Ports (optional)** empty blocks every port; she fills it in only to block particular ones. The **Domain** field takes the hostname to block, and it accepts a wildcard. Entering `*.example.com` covers the subdomains but not `example.com` itself, so shutting out both takes a block for the wildcard and another for the bare domain. Each block lives in a bundle and stops requests that a channel's sandbox sends through Agent Proxy, the proxy at the sandbox's network boundary, in the channels where that bundle applies.